A nightly import script at a regional museum network copies Claude events into a spreadsheet tool. It saves its position as soon as each response arrives, so when the disk filled up halfway through a run, the next run skipped events that had never been written.

The Activity Feed of the Compliance API supports a safer backfill pattern, one that walks toward older events and saves its place last. The cursor is the `last_id` of a page, sent back unchanged as `after_id`. With no stored cursor, `after_id` is left out. A null `last_id` leaves the cursor untouched, and the loop ends when `has_more` is false.

```text
cursor = stored_cursor
loop:
  if cursor is not null:
    page = GET /v1/compliance/activities?after_id={cursor}&limit=100
  else:
    page = GET /v1/compliance/activities?limit=100
  store(page.data)
  if page.last_id is not null:
    cursor = page.last_id
  if not page.has_more: break
persist(cursor)
```

The cursor is persisted only after every page it covers has been stored. The key needs the `read:compliance_activities` scope.